# Deciding whether a task suits Outcomes in Claude Managed Agents

Outcomes, part of the Claude Managed Agents beta, adds a second agent to a session. You write a rubric that describes what "done" looks like and how to verify it. A grader checks the writer agent's artifact against that rubric after each writer turn and either passes it or returns a per-criterion list of gaps. Four questions help decide whether to use it.

**Can you write down what good looks like?** This is the basic test of fit. If the feedback you would give in a manual review could be written before the agent starts, it can go in a rubric. The clearest matches are attention-to-detail tasks and exhaustive-coverage tasks, such as a research brief that must cover seven topics and quote every source verbatim.

**Is the quality you want subjective?** That does not rule Outcomes out. Subjective quality works too, on the condition that the rubric pins down the bar.

**Can each criterion make the grader produce evidence?** A rubric has to do this, because a grader with no evidence to produce approves whatever it is shown. For a cited brief, evidence means fetching every cited URL, searching each page for the quoted string, and checking that the quote supports the claim.

**Does the work involve more than one goal?** A session runs only one outcome at a time. Several goals can still be handled in sequence by chaining: when one loop terminates, the session becomes conversational again, and sending another `user.define_outcome` event starts a new outcome.